"Please don't spend too long on this" sits at the top of the prompt in an astronomy club's cataloguing agent, which has Claude work through years of observation notes. The Java developer would rather state the allowance as a request setting than as a sentence.

Task budgets on the Claude API are the matching feature, and they are beta. The Anthropic Java SDK sets a task budget through the output config, in three nested parts: a `BetaTokenTaskBudget` goes into `taskBudget(...)` on the `BetaOutputConfig` builder, and that config goes to `.outputConfig(...)` on the request. In outline, with the remaining builder calls elided:

```java
.outputConfig(BetaOutputConfig.builder().taskBudget(BetaTokenTaskBudget.builder()...))
```

Since the feature is beta, the request is sent with `client.beta().messages()` and built with the `MessageCreateParams` from `com.anthropic.models.beta.messages`, which is a different class from the non-beta one of the same name.